**Q: I assumed agentic engineering took off at Delivery Hero because they finally picked the right coding tools. Is that how they tell it?**

No. Rodrigue Schäfer, Delivery Hero's Vice President of Platform, credits the models over the tools. In the Claude case study on Delivery Hero he said: "The tooling itself wasn't the main driver of the success of agentic engineering." He continued: "The main driver was the new models that were substantially better in terms of quality." Agentic engineering here means having AI agents carry out software development work. Schäfer's view fits the company's setup, in which engineers were not locked into a single tool and instead reached the models on Google Cloud from whatever coding tools they already preferred.